`runner.params[:messages]` holds the conversation history in the Ruby SDK's tool runner, the beta helper that runs Claude's tool-use loop. Reassigning it counts as taking over message history, meaning that you manage the conversation's messages yourself, only inside an `each_message` or `each_streaming` block. A reassignment made anywhere else, such as between two `next_message` calls, does not take over the history.